Visitor Management in Zoom Rooms uses OAuth scopes that begin with `visitor_management:`, and each has a plain form and an `:admin` form. The Zoom plugin's granular-scopes reference (Anthropic's knowledge-work-plugins repository) lists six:

- `visitor_management:read:list_invitations` gets a list of visitors by location.
- `visitor_management:read:invitation_details` gets invitation details by invitationID.
- `visitor_management:write:invitation` sends an invitation.
- `visitor_management:update:invitation` updates one.
- `visitor_management:delete:invitation` deletes one.
- `visitor_management:write:check_in` checks in a visitor.